# Design note: input checks in front of a desktop executor

**Goal.** Our Python service runs calls from the Claude API's computer use toolset, `computer_toolset_20260801`. We want a check that runs before anything touches the desktop. It receives a member name and the block's `input`, and returns a problem description or `None`.

```python
IMPLEMENTED = {"type", "key", "hold_key", "wait", "scroll", "screenshot"}

def check(name, params):
    if name not in IMPLEMENTED:
        return f"{name} is not available"
    if name == "key" and not 1 <= params.get("repeat", 1) <= 100:
        return "repeat must be 1 to 100"
    if name in ("hold_key", "wait") and params["duration"] > 300:
        return "duration is limited to 300 seconds"
    if name == "scroll" and params["scroll_direction"] not in (
        "up", "down", "left", "right"
    ):
        return "unknown scroll_direction"
    return None
```

**Numbers.** `repeat` belongs to `key`, defaults to 1 and tops out at 100. `duration` is measured in seconds for both `hold_key` and `wait`, with a ceiling of 300. `wait` simply pauses before the next action, for instance while an application loads. `scroll_amount` counts wheel clicks, so the executor must not treat it as a pixel distance; `coordinate` and modifier `text` may be absent on a scroll.

**Strings.** `text` cannot be parsed by one shared routine. For `type` it is a literal string entered at the current keyboard focus. For `key` and `hold_key` it names a key or combination such as `"Return"`, `"ctrl+s"` or `"alt+Tab"`, which `key` presses and `hold_key` keeps down.

**Missing members.** All members are enabled by default, `zoom` included. An environment that can't produce zoom images should withhold `zoom` through the toolset's `configs` parameter rather than leave it on and return errors. If a call for a withheld or unimplemented member still arrives, that block gets a `tool_result` with `is_error: true`.